The Client ID Metadata Document flow in SEP-991, the Model Context Protocol (MCP) proposal created 2025-07-07, begins with an authorization request whose `client_id` is the MCP client's metadata URL:

```
client_id=https://app.example.com/oauth/metadata.json
redirect_uri=http://localhost:3000/callback
```

The authorization server authenticates the user, detects that the `client_id` is formatted as a URL, and sends a GET request to it. The response is a JSON metadata document with fields such as `client_id`, `client_name` and `redirect_uris`.